An architecture firm's drawing-review tool stores documents through the Files API on self-hosted Claude Managed Agents. After restoring a database backup, the developer suspects that some files no longer have any contents. Her plan is to download each one by hand and note the failures.

A server command does this job. When a restored deployment uses the Files API, list the files whose contents are gone by running:

```bash
cma-server files audit
```

The instructions for running it are in the documentation inside the new release's archive, so keep that archive even when rolling back to the old release. If the restore didn't change releases, the new release is simply the one that you run.

The audit is part of returning the deployment to service. Files API outputs written after the backup are lost in a restore, so needed ones should be downloaded while the new release still runs.